**Briefing: Server-to-Server OAuth in the Zoom Plugin for Claude**

**What the plugin is.** The Zoom plugin is a partner-built Claude plugin for planning, building and debugging Zoom integrations, published in the GitHub repository anthropics/knowledge-work-plugins. Its OAuth flows guide counts four OAuth 2.0 flows that Zoom supports: User OAuth, Device Flow, Chatbot and Server-to-Server (S2S) OAuth.

**What the guide says in favor of S2S OAuth.** It lists three advantages. Simplicity comes first, since the flow has no redirect URIs and no user interaction. Security comes from storing credentials server-side only. Reach is account-wide, because a single token covers all account operations.

**The caveat.** S2S OAuth issues no refresh token.

**How the sample code is built.** The plugin's JavaScript example makes the call with `axios.post` and encodes the body with `qs.stringify` from the `query-string` package. All three credentials come from `process.env`. The body carries `ZOOM_ACCOUNT_ID`:

```javascript
qs.stringify({
  grant_type: 'account_credentials',
  account_id: process.env.ZOOM_ACCOUNT_ID
})
```

The other two, `ZOOM_CLIENT_ID` and `ZOOM_CLIENT_SECRET`, are joined with a colon, wrapped in `Buffer.from` and converted with `.toString('base64')` to form the Basic authorization header:

```javascript
headers: {
  'Authorization': `Basic ${Buffer.from(
    `${process.env.ZOOM_CLIENT_ID}:${process.env.ZOOM_CLIENT_SECRET}`
  ).toString('base64')}`,
  'Content-Type': 'application/x-www-form-urlencoded'
}
```

The example wraps these pieces in an async function named `getToken`, which posts to `https://zoom.us/oauth/token` and returns `response.data`.